**`isError: true` in an app tool**

Returning `isError: true`, or throwing an error, is how an app tool in an MCP App's view reports a failure. Claude then receives an error result, but that result might not include the tool's message. For a problem that Claude can fix, for example by changing an input, return a normal result that says what to change. This TypeScript check from an `oncalltool` handler does so:

```ts
if (name !== "add_item" || typeof args?.name !== "string") {
  return {
    content: [
      { type: "text", text: "Nothing was added. Call add_item with the item's name as a string." }
    ]
  };
}
```